**`spawn-runner` hook output**

The `spawn-runner` hook is the executable that the Claude Code self-hosted runner orchestrator runs once per spawn request to submit a runner workload to your platform. Whatever it prints on stdout or stderr appears in the orchestrator's log. Keep secrets out of both streams, not only stderr. The hook belongs to on-demand runners in self-hosted environments, in public beta on Team and Enterprise plans.